**Q: I've been reading both agents in anthropics/commerce-agents, and it looks like only the merchant side makes second model calls through delegates. Did I miss one on the shopping side?**

You read it correctly. `ShoppingAgent` registers no delegates in Anthropic's anthropics/commerce-agents. A delegate here means a `DelegateExtension`, a second model call that gets a brief and returns one validated result.

`MerchantAgent` is the role that uses them. It has one built-in delegate instance, `run_analysis`, and it takes `extra_delegates` for additional ones. The commerce-merchant-operations skill covers `run_analysis`. The model that runs the delegate is set by `analysis_model` on `MerchantAgentConfig`.